**Total newcomer here. What is "sign-up from your connector," in plain terms?**

**Answer:** When someone adds your connector, Claude shows them a dialog box with a **Continue with Claude** option. That dialog box is the feature. Your listing doesn't get it by default: it remains off until you ask Anthropic to enable it, and Anthropic reviews the connector before doing so.

Know its status before you build on it. The feature belongs to Signing in with Claude, a Beta Service, meaning prerelease software provided under your agreement with Anthropic, such as the Commercial Terms of Service, and the Service Specific Terms. During the beta, endpoints, parameters and behavior can change, and it might not be suitable for production use.